During a cleanup of old accounts, an ops engineer at an e-learning company finds a non-human account with an outdated name. He considers swapping it for a fresh one, or simply archiving it. Many schools already pay for their Claude usage through the product.

He should first check whether it is the operator service account of the company's Linked billing app. Linked billing (beta, Claude API) has customers pay through their own Claude organization, and the operator is the only account that can bill them.

Once customers are linked, both actions have consequences. Changing the operator stops the customers' OAuth tokens from billing. Archiving it goes further and stops all billing as the app. After either action, `auth.claude.com` refuses to refresh a working token with `unauthorized_client`, while an already revoked or expired token gets `invalid_grant` after a change and either error after an archive.